A software testing company on Amazon Bedrock has a bot that operates its customers' desktop apps on screen to look for bugs. The bot was written against the earlier computer use tool, `computer_20251124`. The lead engineer wants Claude Fable 5.2 but has no time this quarter to rewrite the tool handling.

On Amazon Bedrock, the rewrite isn't required. Claude Fable 5.2 and Claude Mythos 5.2 both accept `computer_20251124` there. With Bedrock's InvokeModel API, the request body carries the beta name in its `anthropic_beta` array:

```json
"anthropic_beta": ["computer-use-2025-11-24"]
```

Bedrock is the only exception. On every other platform, a request to either model that declares `computer_20251124` returns a 400 `invalid_request_error`, and computer use goes through the `computer_toolset_20260801` toolset. If the company later runs the bot on the Claude API, it will have to move to the toolset.